**Q: Before I read any code, can someone give me the big picture of what a Zoom bot on Linux does from startup to getting media?**

The Linux guide in the Zoom plugin for Claude lays out the core workflow of a Zoom Meeting SDK for Linux application as four steps in a fixed order:

1. InitSDK initializes the SDK.
2. AuthSDK authenticates with a JWT token, and the OnAuthComplete callback signals this step.
3. JoinMeeting enters the meeting, and the onInMeeting callback signals this step.
4. Raw Data Subscribe sets up the subscription to raw media data.

Only the two middle steps have a callback attached in the guide's workflow. Authentication comes before joining, and subscribing to raw data comes last.